**`BetaManagedAgentsDeletedMemoryStore`**

`BetaManagedAgentsDeletedMemoryStore` is the object returned by Delete a Memory Store, a beta endpoint of the Claude API on Amazon Bedrock. It serves as confirmation that a `memory_store` was deleted. A client receives it in reply to this request:

```
DELETE /anthropic/v1/memory_stores/{memory_store_id}
```

Receiving the object means the deletion has taken place, and that deletion can't be undone.